A real-estate staging app sells a flat-price package and wants each agent job to cost no more than a fixed amount. The developer sets a session budget of "500" in Claude Managed Agents (amounts are in cents, so $5) and treats it as an absolute ceiling.

With async tools (beta, header `managed-agents-2026-04-01`), the cap limits new work but doesn't freeze the total. Once the session reaches it, new calls don't run. Scripts that are already open, and their open calls, can keep going, and they add to the list cost until they end. If a call needs approval and the developer allows it at the cap, that call runs too.

The package price therefore needs room above the cap for work in flight, and the approval screen shouldn't assume that the budget will block an approved call.